Speeds of up to 2.5x faster are offered to users of Claude Opus 5.5 in Claude Code and on the Claude Platform, at a price of $8 / $40 per million tokens, where the first number covers input and the second covers output. Anthropic calls this option fast mode and has released it as a research preview, so both the status and the higher price are part of choosing it.